Finish setup is step 5 of applying for Enterprise Frontier Safeguards (EFS, in beta), and a company that is already eligible goes there directly. On Claude Platform, Claude Platform on AWS, or Claude Models on Google Cloud (Anthropic managed), eligibility is visible in the Claude Console. The sign is an **Enterprise Frontier Safeguards** entry on the Programs page at https://platform.claude.com/settings/programs.